An account on a negative trajectory needs a conversation that first understands the decline and then reverses it. The rep should know exactly what dropped and when it dropped, check whether any tickets remain unresolved, and arrive with a concrete action plan. Questions come before solutions, and the decline signals are acknowledged without defensiveness. In the partner-built Common Room plugin, the call-prep skill's call-types guide names this conversation the Save / Risk Call.